Every Friday, Kenji, a marketing analyst, re-exports the same report and emails it to three managers, who then lose track of which attachment is current. He wants one link that always shows the latest numbers while older runs stay available.

The build-view skill in the Deepline plugin for Claude offers that. It shares results or keeps a recurring report through a view, which Deepline's marketplace listing defines as a fixed URL on views.deepline.com that shows what a Play returns. Every run is kept as a version, so earlier results remain alongside the newest one. The listing says to use build-view when results go to other people, which fits Kenji's case: he would send the managers the single views.deepline.com address instead of a new file each week.